**Claude Security GitHub Action: trust everyone who can push**

The Claude Security GitHub Action, which runs the Claude Security plugin for Claude Code in GitHub Actions, should be used only where everyone who can push is trusted. Text in a pull request can steer the scan, and the scan can run the pull request's code. Push access carries further powers: anyone who has it can edit the workflow, use the workflow's model credential and pass the check. The plugin's CI documentation points to its `SECURITY.md` file on this point.